The roi-attribution skill in Common Room's partner-built plugin, kept in Anthropic's knowledge-work-plugins repository, closes Step 6 with a report to the user. After Claude has added organizations to a segment of attributed accounts with `commonroom_update_object`, it states what was added. It also lists anything that was rejected and gives the reason for each rejection.